**Q: Is there a call to check an external key from Python? And one to remove it? Do they hand me the key object back?**

A: Both calls exist in the Anthropic Python SDK, on the beta resource `client.beta.organization.external_keys`, and each has its own response type instead of `BetaExternalKey`:

```python
result = client.beta.organization.external_keys.validate(external_key_id)
deleted = client.beta.organization.external_keys.delete(external_key_id)
```

Here `client` is your SDK client. `validate(external_key_id)` sends POST /v1/organizations/external_keys/{external_key_id}/validate and returns an `ExternalKeyValidateResponse`. Note that validation is a POST request. `delete(external_key_id)` sends DELETE /v1/organizations/external_keys/{external_key_id} and returns an `ExternalKeyDeleteResponse`. Each method takes the external key's ID as its only argument.